Round seven of tuning a Claude-powered wine-pairing assistant would normally bring another prompt rewrite and a diff saved in that round's folder. Rounds four to six, though, left the test score flat within noise, and the developer wonders what round seven should contain.

In the `/claude-api hillclimb` workflow, which iterates an app against a fixed eval, a plateau calls for one round of categorizing with no content edit. The remaining train-split failures are bucketed by root cause, and the bucket counts are written to that round's `vN/change.md` in place of the usual content diff. The developer is told how many of the remaining failures aren't gaps in the tuned content and what each cluster needs. Work is then dispatched per bucket: grader problems get a grader fix, harness errors get a harness fix, and so on, instead of one more content round aimed at everything.